**Q: My boss wants portfolio reports and a slide deck, and I'd love to automate some routine steps too. What does the AppFolio Realm-X connector actually let me ask Claude for?**

According to its listing in the Claude marketplace, the AppFolio Realm-X connector, which links Claude to AppFolio, covers each of those needs. Users can have Claude go deep with data analysis, and they can have it create reports and presentations. For automation, the listing says users can "build and trigger complex workflows to run in AppFolio." That wording names two steps: a workflow is built through Claude, and it is also set off through Claude. The place where the workflow runs is AppFolio.